Calling a tool by the wrong name, or calling it on the wrong endpoint surface, can make a Zoom MCP request fail. The way out, as given in the Zoom plugin's zoom-mcp runbook in Anthropic's knowledge-work-plugins repository, is to run `tools/list` again and switch to the names that the active MCP server currently reports. These mistakes are the likely causes the runbook assigns to the message `-32602 Can not found tool: ... in this MCP Server`.